# How to sign in to Claude Code with your Google Cloud credentials

Claude Code includes a login wizard for Google Cloud's Agent Platform, the Google-managed service previously named Vertex AI. The work is split: the wizard configures Claude Code, and you prepare Google Cloud Platform (GCP) yourself.

## Step 1: Prepare the GCP project

This step is needed once per project. Enable the Agent Platform API, then request access to the Claude models you want in the Agent Platform Model Garden at `https://console.cloud.google.com/vertex-ai/model-garden`.

## Step 2: Open the login menu

Start Claude Code:

```bash
claude
```

At the login prompt, choose **3rd-party platform** and then **Google Vertex AI**. The prompt still labels Agent Platform with its former name, so this is the correct entry. If Claude Code is already signed in, type `/login` to reach the same choices.

## Step 3: Pick an authentication method

The wizard lets you authenticate to Google Cloud in one of three ways:

1. Application Default Credentials from `gcloud`, the Google Cloud SDK's command-line tool
2. A service account key file
3. Credentials that are already present in your environment

## Step 4: Give the project, region and models

Enter your GCP project and region when asked. The wizard checks which Claude models that project is able to invoke and offers to pin them.

## Result

Your answers are saved in the `env` block of your Claude Code user settings file. Because the values live there, you have no environment variables to export by hand.